**Validation rules and performance guidance in `SKILL.md`**

Some constraints on an Agent Skill are strict validation rules and others are recommendations, and authors benefit from telling the two apart. An Agent Skill is a directory of instructions and resources that Claude reads when it becomes relevant. Its main file, `SKILL.md`, opens with YAML frontmatter and continues with a body of instructions.

The frontmatter falls under validation rules. It requires two fields, `name` and `description`. The `name` may run to 64 characters at most and may contain only lowercase letters, numbers and hyphens, so `invoice-parser` qualifies, while `Invoice-Parser`, `invoice parser` and `invoice_parser` fail because of capitals, a space and an underscore. XML tags and reserved words are also forbidden in the name. The `description` cannot be empty, cannot exceed 1,024 characters and cannot contain XML tags.

Passing validation does not make a description useful. A string such as "Handles documents" satisfies every rule, yet it falls short of the quality standard, which asks for a specific description that includes key terms and states both what the Skill does and when to use it. "Extracts totals and line items from PDF invoices. Use when the user asks about invoice amounts" meets both standards.

The body is governed by guidance. Keeping it under 500 lines is recommended for optimal performance, and once Claude loads `SKILL.md`, every token in it competes with conversation history and other context. An author whose body exceeds that length splits the content into separate files through progressive disclosure, the approach in which Claude reads additional files only when a task needs them. References to those files stay one level deep.

| Element | Limit | Kind |
|---|---|---|
| `name` | 64 characters | Validation rule |
| `description` | 1,024 characters | Validation rule |
| Body | Under 500 lines | Recommendation |